**The manual code-reading checklist**

The manual checklist is the mandatory part of reading code in a Claude API preserved thinking migration (models such as Claude Fable 5.2 and Sonnet 5.5+). Running `prefix_diff.py --scan` is optional, and the hand reading happens whatever the scan finds. It covers nine areas where edits to already-sent content hide: prompt assembly, tool declaration, history management, injection, modes, tools listed in the prompt, persistence and resume, thinking handling, and sessions.